# Briefing: deletion APIs in the Zoom Phone classic write scopes

**Subject.** This briefing sorts Zoom Phone's delete operations, and their neighbouring APIs, by classic OAuth scope. A scope is a named permission with a list of associated APIs. The lists come from the classic scopes reference in the oauth skill of the Zoom plugin, found under `partner-built/zoom-plugin` in anthropics/knowledge-work-plugins.

**Call records.** `phone:write` is associated with "Delete a user's call log", "Delete a user's call history", "Delete a call recording" and "Delete a voicemail". Its related update entries are "Update Auto Delete Field", "Update Recording Status" and "Update Voicemail Read Status".

**Call-handling groups.** These APIs are listed under `phone:write:admin` and are absent from `phone:write`. A shared line group can be deleted as well as created and updated, and the list includes "Delete a monitoring group" and "Remove members from call pickup group". On the constructive side, the admin scope covers creating call queues, adding members and numbers to them, adding and updating call handling settings, and updating an auto receptionist policy.

**Devices.** `phone:write:admin` lists "Delete a device", "Delete a provision template", "Delete firmware update rule" and "Unassign an entity from the device". The same list holds the APIs that add or update a device, assign an entity to it, add or update provision templates and reboot a desk phone.

**Emergency records.** "Delete an emergency address" and "Delete an emergency location" are `phone:write:admin` entries. They are matched by APIs for adding an emergency address, batch adding emergency service locations and updating an emergency service location.